A guessed property name costs very little to test in a Claude API project written in C#. The developer writes `Program.cs` with the most likely name and compiles it. If the guess is wrong, the compiler points at the mistake in a few seconds, quicker than any reflection probe (code that lists the SDK's members at run time) could answer. The error to look for is CS1061, where `X` stands for the type and `Y` for the missing member.

```text
error CS1061: 'X' does not contain a definition for 'Y'
```